**`cited_text` in a Claude API citation**

The `cited_text` field is part of each citation that the Claude API returns when citations are enabled on a document. It holds the exact text from your document that supports Claude's statement. If Claude makes a claim about Earth's atmosphere based on a file you provided, `cited_text` contains the wording from that file which backs the claim, while other citation fields identify the document and the location of the passage.